Option B of the `/demand-received` skill is the holding letter, one of the responses to an inbound demand defined in the litigation-legal plugin of Anthropic's claude-for-legal repository. According to the skill, it suits cases where counsel needs time to investigate and does not want to concede anything or trigger the sender's deadline math. A holding letter resolves nothing, but it buys 2-4 weeks. The next step is a short acknowledgment draft.